**Q: I inherited a repo with strings like `computer_20250124` and `computer-use-2025-01-24` scattered around. What are these, and are we stuck with them?**

Those are two different kinds of identifier for Claude's computer use tool. Names with underscores are tool versions: `computer_20251124` and `computer_20250124` are the earlier ones. The hyphenated strings are beta headers, and the two listed for computer use are `computer-use-2025-11-24` and `computer-use-2025-01-24`. You aren't locked in. An integration on either earlier version can be migrated to the `computer_toolset_20260801` toolset, whose requests need no beta header. Check your model first, since Claude Opus 4.7, Claude Opus 4.6, Claude Sonnet 4.6 and Claude Opus 4.5 support computer use only through `computer_20251124`, whereas Claude Opus 5.5 on the Claude API accepts only the toolset.